**When to write "deleted" in a job log**

A script that removes claude.ai content through the Compliance API for a Claude Enterprise organization should log success only after inspecting the response body. A successful delete returns an `id` plus a discriminator, and the discriminator is what confirms the result. After a chat deletion, a body such as `{"id": "claude_chat_01H5CWunD7RpVJ5bHa8RCkja", "type": "claude_chat_deleted"}` passes the test. For files, project documents, and projects, look up the expected string in that endpoint's response schema. The field to compare in every case is `type`.